The initiating-coverage skill's quality checklist, in Anthropic's anthropics/financial-services repository, requires several valuation tables in the DOCX initiation report. A comparable companies table must carry a statistical summary of max, 75th, median, 25th and min. The DCF (discounted cash flow) calculation table has 30-40 rows, and the WACC (weighted average cost of capital) calculation table has 8-10 rows. Two sensitivity tables are needed, plus 2-3 additional financial or competitive tables.